**`safety_reason` in the claude-for-manufacturing downtime record**

`safety_reason` is a string-or-null field in the claude-for-manufacturing plugin's downtime record, required when `safety_flagged` is set. It names which trigger applies from the "What counts as a safety implication" part of the `breakdown-diagnosis` skill's SKILL.md, together with the evidence. When the flag is false, the field reads "none of the safety triggers shown", as in the contract's worked example:

```yaml
safety_flagged: false
safety_reason: "none of the safety triggers shown"
```